**When does my Claude Pro week start over?**

*I subscribed on a Tuesday, so I figured the weekly limit resets every Tuesday, or maybe seven days after my first message.*

Neither one determines it. On the Claude Pro plan, the weekly usage limit resets at a fixed time each week that is assigned to your account. That reset day and time stay the same regardless of when you start using Claude or when your subscription begins. You receive your full weekly allowance each cycle. To find your next reset time, open Settings > Usage.